A logistics company's backend starts shipment-tracking agents on Claude Managed Agents (beta) using a workspace key. When the developer pulls the usage report from the legacy Usage and Cost API to attribute the spend, both the key and the account come back empty for these sessions.

The empty values are by design. Sessions started with a workspace key, or started by a deployment, are reported under an Anthropic-managed service account whose ID has the form `svac_...`. For that usage, `api_key_id` and `account_id` are both `null`.

To see the account, the developer groups the report by `service_account_id`. The `account_id` grouping serves a different set of sessions: those a member started in the Claude Console or with a personal key scoped to a single workspace.